**Q: How do I force Claude Code to ring the terminal bell every time, no matter which terminal I'm in?**

Set the notification channel explicitly in `~/.claude/settings.json`:

```json
{
  "preferredNotifChannel": "terminal_bell"
}
```

The setting `preferredNotifChannel` decides how Claude Code delivers its notification, which fires when Claude finishes a task or waits on a permission prompt while you appear to be away. With the value `"terminal_bell"`, Claude Code sends the bell character regardless of the terminal or the profile in use. Apple Terminal users need one more step to hear anything: open **Settings > Profiles > Advanced** and turn on **Audible bell**. Without that option, the character is sent but makes no sound.